A medical writer new to trial documents reaches the part of a protocol that covers tests and measurements. She is unsure whether to open with an introductory paragraph, and where to list the measures showing that the treatment works.

In the FDA clinical protocol template bundled with the clinical-trial-protocol skill (anthropics/healthcare GitHub repository), this is Section 8, "Study Assessments and Procedures." The template states that no text is to be entered directly under that heading; content goes under the relevant subheadings instead. So she writes no opening paragraph.

Her measures belong in Section 8.1, Efficacy Assessments. There she lists and describes all study procedures and evaluations done to support the determination of efficacy, as per the primary and secondary objectives outlined in the protocol. The template is a suggested format for Phase 2 and 3 NIH-funded trials under an FDA IND or IDE application.